The back office of a furniture marketplace asks every minute whether its listing-writer agents have finished, and most answers are "no change". The developer wants to be told when something important happens.

Claude Managed Agents offers webhooks for this, in beta under the header `managed-agents-2026-04-01`. A webhook endpoint is notified of major state changes, so the polling loop can go. Event families include session, vault, vault credential, agent, deployment, deployment run and environment events, which lets one back office follow both running work and the resources behind it.

Webhooks do not replace the live channel. A session is a long-running interaction, and most real-time interaction with it goes through the SSE event stream. A seller watching the agent work belongs on that stream, while the back office subscribes to webhooks such as `session.status_idled` and `session.status_terminated`, then fetches the session with a `GET` call.